App status controls when the Claude Console insists on proven domains for a Linked billing app, a Claude Platform OAuth beta feature. A proven domain is one your organization has verified with a DNS TXT record. For an app in testing, the check happens only at publishing. For an app that is **In review**, an edit goes through only if the homepage and all redirect URIs other than local ones already sit on your organization's proven domains. If they don't, the Console refuses the edit and offers no way to prove a domain, so a move to an unproven domain waits until the review finishes.